To keep costs predictable, the operations manager of an architecture practice plans one tight company-wide cap on Claude spending and nothing else. It looks simple, but one designer running long jobs could use up the whole amount before the month ends.

Claude Enterprise offers spend limits at the organization, group and individual levels, and Anthropic advises admins to put limits in place at all three. Group limits apply to groups defined with RBAC (role-based access controls), and individual limits apply to one user. The Organization level is the one to handle with caution: once it is hit, all accounts lose access to Claude Enterprise.

A better plan has the Primary Owner or an Owner open Organization settings → Usage, cap the designer individually, cap each studio as a group, and set the organization limit high enough that normal work does not lock everyone out.